The Flipsnack connector for Claude can share a flipbook collection by email. The feature applies to published collections, and the sharing uses the brand settings of the user's Flipsnack workspace. Flipsnack is a platform for digital flipbooks such as magazines and brochures, and the connector requires admin access to a Flipsnack workspace on a paid plan.